**Troubleshooting structured outputs in the Claude Agent SDK**

Structured outputs make a Claude Agent SDK agent return JSON that is validated against a developer-defined schema. The entries below use the account-intelligence agent from Anthropic's agent-sdk-workshop, a Python agent whose briefing includes lists of "signals", short observations about a customer account such as "Usage up 40% QoQ".

**Concern: the model might return broken JSON and crash the pipeline.**
The SDK guards against this. Output that doesn't match the schema causes the SDK to tell the model to retry, so you never see malformed JSON.

**Concern: the prompt says nothing about JSON or field names.**
No prompt change is required when you add a schema. Adherence to the schema is handled automatically by the SDK.

**Symptom: the JSON is valid, but the signal entries are longer than you want.**
Wording is something you can still adjust through the prompt. An instruction like "Keep each signal under 10 words" asks for terse list entries while the SDK continues to take care of the schema.

**Symptom: colleagues who used to read the agent's prose briefings now get only JSON.**
You don't have to serve one audience at the expense of the other. The workshop observes that many production agents support the two formats side by side. One arrangement is a `--format json` flag. Another keeps the prose briefing and adds a separate "export" sub-agent whose job is to convert that prose into the structured shape.